An interior design firm's upload screener lumps two results under "no tag available," so a mood board image and an encrypted Excel budget get identical treatment. The developer wonders whether they should.

They mean different things in Inference hooks file checks (beta) for Claude Enterprise, where each file frame sent to the AI security server reports a Microsoft Purview sensitivity label answer in `file.sensitivity_labels.type`. `unreadable` says the file can hold a label but Anthropic couldn't read one. `not_applicable` says Anthropic doesn't read labels from that kind of file at all, such as an image or a text file.

Neither answer shows the upload is unlabeled, because a person can cause both. Encrypting a file can produce `unreadable`, and putting a labeled file in a ZIP file can produce `not_applicable`. Each answer needs its own allow or deny decision.